**Restart after toggling a hook's flag file**

Claude Code has to be restarted after a flag file is created or removed, or its hooks will not recognize the change, according to the hook-development reference in Anthropic's plugin-dev toolkit. The note covers both directions of the switch. Turning the example hook on means running `touch .enable-security-scan` and then restarting. Turning it off means running `rm .enable-security-scan`, followed by another restart. The hook script checks for that file and exits early when it is missing. This on/off procedure belongs to Pattern 9 of the reference, Temporarily Active Hooks.